**Q: My company put me on a Claude Team plan. Which button do I click on the sign-in screen in the Claude Code extension for VS Code?**

Click **Claude.ai subscription**. That button on the chat panel's sign-in screen covers the Pro, Max, Ultra, Team, and Enterprise plans, so your Team plan belongs there. You don't complete the sign-in inside VS Code itself: after you click the button, you finish in your browser. The **Anthropic Console** button on the same screen serves a different group, people who have a Claude Console account and pay for API usage, so skip it when you want to use your plan.